An autofill image field in a Canva design accepts just one kind of value: the asset ID returned by an upload. A Shopify image URL therefore has to be turned into such an ID before the product photo can fill a slot. The steps are to start an upload from that URL, keep polling the job until it reports success, and save the returned ID. Anthropic's small-business plugin gives Claude these instructions in its social-content-engine skill.